Volunteers who run an astronomy club's telescope-booking site have written a `CLAUDE.md` file of project notes that now scrolls for several screens. One of them wants a throwaway script that prints how much of Claude's input the file represents, since a word count doesn't answer that.

The Claude API measures this in tokens through its `count_tokens` endpoint, and the Anthropic Python SDK needs only a few lines:

```python
from anthropic import Anthropic

client = Anthropic()
resp = client.messages.count_tokens(
    model="claude-opus-5-6",
    messages=[{"role": "user", "content": open("CLAUDE.md").read()}],
)
print(resp.input_tokens)
```

The script creates a client, reads the file into a string, sends that string as the content of one user message, and prints `input_tokens` from the response. Token counts are model-specific, so `claude-opus-5-6` belongs here when that model will run inference. For any other Claude model, substitute its ID.